**Q: Can fast mode be turned on through Claude Code settings? And my team lead wants the opposite, where people have to choose it every time. Possible?**

Both are possible. `fastMode` turns fast mode on for sessions where it's available. That condition matters: the setting applies only to sessions that have fast mode available to them.

Your team lead wants `fastModePerSessionOptIn`, which requires developers to turn fast mode on in each session.

The two Claude Code keys share the scope `Any file`. You can place them in `~/.claude/settings.json`, `.claude/settings.json`, `.claude/settings.local.json`, or the managed settings an organization deploys.